**`--server-auto-mode-lists`**

`--server-auto-mode-lists <mode>` is a Claude Code self-hosted runner flag (public beta on Team and Enterprise plans, v2.1.295 or later). Anthropic's control plane can send auto mode classifier rule lists with a session, namely `environment`, `soft_deny` and `allow`, and this flag chooses which of them may reach that session. `all` applies all three, `no-allow`, the default, withholds `allow`, and `none` applies no list. An invalid value stops the runner at startup. The variable is `SELF_HOSTED_RUNNER_SERVER_AUTO_MODE_LISTS`.

```
--server-auto-mode-lists none
```